**`program_error`**

`program_error` is the error type for a failed workflow in Claude Managed Agents (beta). A workflow is a program that an agent writes to run many agents, each in its own session thread. A run ends with an `error` result of this type when the workflow's code failed, or when it broke a rule for workflows other than a limit. It also applies when one of the run's threads failed or couldn't be created and the workflow let that end the run.